`is_error: true` is the flag on a `tool_result` block that tells Claude a tool call did not succeed. In the Go SDK's beta tool runner (`BetaToolRunner`), a handler whose approval gate returns an error produces exactly this kind of result. An approval gate is a check at the start of the handler. Because the handler returns at the gate, the tool's work never runs, and Claude receives the error.